**Why sandbox pod limits rose by 0.5 CPU and 128 MiB**

Half a CPU and 128 MiB of memory appear in a sandbox pod's limits once file copying is on for self-hosted Claude Managed Agents on Kubernetes. They belong to an added container, one per pod, that carries files into and out of the sandbox for the preview Files API. You produce its image yourself from the release archive's top directory, and the image is named `cma-filesync`:

```bash
docker buildx build --platform "$PLATFORM" -f kubernetes/filesync/Dockerfile -t "$REGISTRY/cma-filesync:$TAG" --push .
```